**Scheduled prompts that return with a saved SSH session**

Scheduled prompts from an old Claude Code session can start running again at their due times without the user being asked. It happens because the engine regards a resumed conversation as turns of its own and acts on the session file's records, as `claude --resume` does. The user may not know the contents either: a title is enough to pick an unseen conversation, and Claude Desktop gives no assurance about the file. This is the behavior of `/resume` on Linux or macOS SSH hosts with Amazon Bedrock, from Claude Desktop 6.28899.6.